Changing the webhook demo's agent in anthropics/claude-quickstarts results in a new version of the existing agent. The procedure has two steps: edit `agents/webhook-demo.md`, then repeat the command that created the resources, from the `webhook-demo/` directory.

```sh
ant apply .
```

What ties the edited file to the agent created earlier is a record of which resource each file turned into. That record is kept in `claude-lock.json`.